**So I type a prompt in Claude Code, nothing happens for a while, and then I get a "Connection refused" message. We use a company LLM gateway. Why the long wait, and what's wrong?**

The silence is Claude Code retrying with backoff before it reports the error. Nothing answered at the gateway's base URL: either the address is wrong, or a VPN or firewall blocks the path. You'll see one of two messages:

- `Connection refused — a firewall or proxy may be blocking it (ConnectionRefused)` when nothing answers at the address
- `Can't reach the API server — check your internet or DNS (ENOTFOUND)` when the hostname doesn't resolve

The code in parentheses varies. For a quicker diagnosis, send a curl test request to the gateway, which fails immediately with the same cause. Then confirm the URL and network path with your gateway team.